**Does better vision in Claude Opus 4.5 matter for a computer use agent, or only for photo and document tasks?**

It matters for both. Claude Opus 4.5 and Claude Opus 4.6 have improved vision capabilities compared with previous Claude models. They perform better on image processing and data extraction, and the gain is most notable when several images are in context at once.

Those improvements carry over to computer use, where the two models interpret screenshots and UI elements more reliably. If your agent needs another boost on images, giving Claude a crop tool or agent skill so it can zoom in on relevant regions has shown consistent uplift on image evaluations.